**Q: I assumed a Notion page title would come back from the API as a plain string. Isn't it one?**

It isn't. Per the notion-api skill in anthropics/claude-tag-plugins, most Notion text (block content, page and database titles, `rich_text` properties) is an array of rich-text objects. Each has a `type`, a payload under that same name, optional `annotations`, `plain_text` and `href`.

```json
{
  "type": "text",
  "text": {"content": "Bold link", "link": {"url": "https://example.com"}},
  "annotations": {"bold": true, "italic": false, "strikethrough": false, "underline": false, "code": false, "color": "default"},
  "plain_text": "Bold link",
  "href": "https://example.com"
}
```

The types are `text`, `mention` (user, page, database, date or link-preview) and `equation`, such as `{"expression": "e=mc^2"}`. Values for `color` are `default`, `gray`, `brown`, `orange`, `yellow`, `green`, `blue`, `purple`, `pink` and `red`, and each of them with a `_background` suffix.